**Questions and answers: diagnosing a portfolio with the BlackRock Advisor Center connector**

*What aspects of a portfolio can it examine?*
BlackRock Advisor Center, a connector for Claude that serves financial advisors, can analyze asset allocation, exposures, expenses, risk factors, and concentration, according to its Claude marketplace listing.

*Can it explain the sources of risk?*
Yes. The listing says an advisor can understand what drives risk when the portfolio is viewed by holding, by asset class, by sector, or by factor.

*What is a trigger?*
The listing uses that word for conditions the connector can identify in a portfolio. Its four examples are excess cash, concentrated stock, fund concentration, and unintended exposures.

*How do triggers relate to the broader analysis?*
The subjects overlap. Concentration is one dimension of the analysis, and two of the example triggers concern concentration, one in stock and one in funds. Exposures are another dimension, and unintended exposures are among the triggers.

*Are there tools for searching?*
Two tool names begin with "search": `search_products` and `search_securities`.

*Which tools deal with links, dates, and terms?*
The names `build_comparison_link` and `get_advisor_center_link` both refer to links. The tool list also contains `get_analysis_date` and `acknowledge_terms`.

*What might an advisor ask first?*
One suggested prompt that touches a trigger directly is "Is this portfolio too concentrated in any single stock or sector?"